At a telecom company on Claude Enterprise, cost codes come from a fixed finance list while team names change often. The developer of an onboarding tool that labels new claude.ai projects needs to know, for each category, whether to offer a free-text box or a fixed menu.

Project tags (beta, Claude Enterprise) expose this on each tag key, the category that reports group by. When the tool lists tag keys through the Admin API, it can read `allow_any_value`:

- `false` allows only the values on the tag key's list. In claude.ai this setting is **Predefined values only**.
- `true` allows any valid value except archived values. In claude.ai this setting is **Any value**.

If `cost_code` shows `false`, a new code has to be added to its list before a project can take it. If `team` shows `true`, a valid, non-archived name can be set directly.